**The loop that waits for a "false" that never comes**

A TypeScript script behind a shipyard's engineering dashboard keeps fetching until the response says no more results remain. Against session data it never exits.

The Claude Compliance API's session endpoints (local sessions on users' machines, remote sessions in the cloud, and session messages) return no `has_more` field, so a test like `has_more === false` is never true. They paginate with an opaque `page` token, and the end of the results is marked by `next_page` being `null`:

```typescript
let page: string | null = null;
do {
  const body = await getJson("/v1/compliance/apps/sessions/remote", page ? { page } : {});
  handle(body);
  page = body.next_page;
} while (page !== null);
```

`getJson` and `handle` are the script's own helpers. The `next_page` value goes back as `page` exactly as received; a malformed token returns a 400 `invalid_request_error`.